Each command in a type foundry's font-building assistant gets a brand-new shell. To compensate, the developer prefixes every request with a directory change and a block of variable exports, and the workaround breaks whenever Claude moves to another folder.

The Claude API's bash tool (`bash_20250124`) is meant to be backed by one persistent session: a single bash process that the application keeps alive across tool calls. Commands run in that process share the working directory and environment variables, as this Python list shows:

```python
commands = [
    "cd /tmp",
    "echo 'Hello' > test.txt",
    "cat test.txt",  # The session is still in /tmp
]
```

The third command runs in `/tmp` because the first one moved the session there, so it finds the file that the second one wrote. Session state lives on the client side, which makes the application responsible for maintaining the shell between turns.